**Reference: what the Hostinger Connector can do besides deploy**

The Hostinger Connector, a plugin found in the Claude plugin marketplace, brings the deployment, management and monitoring of Hostinger services into Claude Code. Its scope spans Websites, Domains & DNS, Ecommerce, Email, Email Marketing, WordPress, Subscriptions & Payments, and VPS. Deployment is one part of that scope. The table below sets the remaining capabilities side by side, grouped by the kind of work involved.

| Kind of work | What Claude can do through the plugin |
|---|---|
| Domains | Search domains and register them |
| DNS | Edit records and snapshots |
| Builds | Check build logs |
| Email | Manage mailboxes |
| Ecommerce | Manage online stores |
| Email marketing | Manage contacts |
| Subscriptions and orders | Manage both |
| VPS (virtual private server) | Control firewalls, snapshots and monitoring |

Snapshots appear in two rows. The plugin lets Claude edit DNS snapshots along with DNS records, and it separately lets Claude control the snapshots of a VPS along with that server's firewalls and monitoring.

The rows also divide into two broad groups. Domains, DNS, build logs and VPS servers concern the infrastructure that a site or app runs on. Mailboxes, online stores, email marketing contacts, subscriptions and orders concern the communication and commercial side of a Hostinger account. The one plugin reaches both groups from inside Claude Code.